Claude Sonnet 5.5, whose Claude API model ID is `claude-sonnet-5-5`, is now a legacy model. It can still be called, but Claude Sonnet 5.6 has taken over as the current Sonnet model, and developers with workloads on the older version should consider migrating to it. The timeline leaves room to plan: Claude Sonnet 5.5 was released on September 28, 2026, and its retirement will come no sooner than September 28, 2027, which is one year later.